**Quantitative observations in a Claude eval input review**

Quantitative observations are the kind of commentary to offer when the input set of a Claude app eval goes up for approval: counts, named cases and measured scores. "Twelve of the 40 cases are billing questions" qualifies, while "looks reasonable" does not. Such remarks accompany the inputs and never replace them, because the reviewer should be shown the actual inputs themselves and not a summary of what the set contains.